**Q: I refine drafts with Claude over many rounds: tighten this part, shift the focus, try again. My instructions change every time, so caching can't help me, can it?**

It can. Iterative editing is one of the tasks where the Claude API's prompt caching works best, as long as the base content you send stays constant while you refine specific aspects of it. Prompt caching saves the preprocessing Claude does on input and reuses it when the same content comes back. In your workflow the instruction is new each round, but the unchanged base text is repeated content. Those rounds execute more quickly, and you pay less for the cached portion. Cached content lasts 5 minutes by default, and every reuse refreshes that timer.